A recruiting agency's scheduling agent uses a calendar service that requires an OAuth sign-in. The developer has been keeping tokens in a local note and needs a proper place for them.

Self-hosted Claude Managed Agents stores these in a vault. When a Model Context Protocol (MCP) server, which gives agents tools for another system, uses OAuth, its tokens go in a vault credential of type `mcp_oauth`.

The self-hosted server refuses that credential unless it has encrypted storage, meaning either an encryption key or a secret manager. Both the Kubernetes install and the Docker Compose install set the encryption key, so an agency that installed either way already meets the condition. If the credential is refused, the developer checks that one of the two is present. For refreshing tokens, the token endpoint's exact hostname also has to be in `mcp.allowed_hostnames`.